Claude Code reads what the developer gives it access to. Inside the working directory, the folder Claude Code is working in, it can read files without showing a permission prompt. Permission prompts, which ask the developer to approve an action, gate three kinds of activity: editing files, running shell commands, and anything outside that working directory. So reading a file in the project folder happens without a prompt, while changing that same file is gated.